**What a status code can and cannot prove about a plugin upload**

In the Claude Platform Plugins API, two requests store files: Create a plugin and Create a version. No endpoint accepts an `Idempotency-Key`, so a repeated upload can store the same files twice, and a single version cannot be deleted afterward. A caller therefore treats the failed response as evidence and reads it before resending.

The evidence comes in five strengths:

- **Not stored:** `400`, `401`, `403`, `413` and `429`.
- **Almost never stored:** `404` and `409`.
- **Stored:** `503` with `error_code: "registration_pending"`.
- **Possibly stored:** any other `5xx`.
- **Possibly stored, with nothing to read:** no response at all.

Each verdict describes one HTTP request. A call made through an SDK or the `ant` CLI is not always one request, because both resend a failed request by default and report only the last response. One call can send the upload up to three times. Suppose that the first attempt stores the files and its response is lost, and a later attempt gets `429`. The caller sees a status that means "not stored" while a new version exists. For that reason, a final `429`, or a final `409` that carries no `error_code`, calls for checking whether the upload was stored before it is sent again. The CLI has no option that turns retries off, so this caution always applies to it.

When the status leaves the question open, the answer comes from reads, such as listing the plugin's versions. The API key that does this work needs a read scope in addition to `write:plugins`.